**Q: Does a STOP result from the privacy-legal use-case-triage skill just mean we owe a longer assessment?**

It does not. STOP is a finding about the activity itself. In the use-case-triage skill of the privacy-legal plugin, found in Anthropic's anthropics/claude-for-legal repository, STOP means the processing activity conflicts with the privacy policy or has no lawful basis as described. The activity needs redesign before proceeding. Cases where an assessment is what's needed fall under two other classifications, PIA REQUIRED (a privacy impact assessment) and DPIA MANDATORY (a regime-mandated data protection impact assessment). The fourth classification, PROCEED, means no PIA is needed.